Claude Desktop v18.35363.2 (2026-12-04) bundled Claude Code 2.1.335 and changed what SSH hosts need: Claude Code 2.1.335 and SSH helper version 3754268ff2b79cd48061380c856bf0e0153061f7. Its release notes also covered 18.35363.0, which many computers got first, with the same Claude Code and SSH helper versions. Administrators who install these components on SSH hosts themselves, or serve them from their own mirror, had to add both before computers updated. Until they did, updated computers might not start or reach SSH sessions on those hosts.